**Recording why a Zoom query was routed**

To show how a routing decision was reached, the router in the Zoom plugin's `zoom-general` reference (anthropics/knowledge-work-plugins) writes three strings: one naming the primary skill, one holding the detected signals as JSON, and one listing the chained skills separated by commas. Signals here are the intents matched from keywords in the developer's prompt. These strings are stored as an array in the handoff contract's `rationale` field. The reference's sample output, which abbreviates the signals, reads:

```json
"rationale": [
  "primary=zoom-meeting-sdk",
  "signals={\"meetingEmbed\":true,\"restApi\":true,\"webhooks\":true,...}",
  "chained=zoom-oauth,zoom-rest-api,zoom-webhooks"
]
```